Assistants, channels, chats and clients each have a list tool for Claude to call on a MyChatBot account: `list_assistants`, `list_channels`, `list_chats` and `list_clients`. Alongside them are get tools such as `get_order_stats`, `get_usage_summary`, `get_chat`, `get_chat_messages`, `get_client`, `get_follow_up` and `get_integration`. Every one of these appears in the tool list of the MyChatBot connector in the Claude marketplace.